**How `modelPicker` rows are checked before display**

Rows in Claude Code's `modelPicker` setting (v2.1.242 or later) are checked against the session before the `/model` picker appears. A row Claude Code can't serve, such as a retired model or one your organization has no access to, is dropped. A row it can't parse is dropped as well, and the rest are kept. A row you can't select yet is grayed out, shown with the reason and moved to the bottom. If no row survives, the built-in lineup stays, filtered by the `availableModels` allowlist as usual.